**We keep our Claude Code configuration in a settings JSON file. Can the GitHub Action pre-approve built-in tools from settings, or are we stuck with a CLI flag?**

Settings work. Add a `permissions.allow` rule to the `settings` input of the `anthropics/claude-code-action` step, and the built-in tools that the rule covers are pre-approved.

The `settings` input holds Claude Code settings in one of two forms: a JSON string written directly in the workflow, or a path to a settings JSON file. Since you already have a file, put the rule there and give its path as the input's value. The flag-based option in the Claude Code GitHub Action is `--allowedTools` in `claude_args`, which takes a comma-separated list of tools.